Pooled budgets are a Claude feature that gives a group one shared monthly amount to spend. Anthropic announced them in the Claude changelog under the title "A team can now share one monthly budget," listing the product as Claude and the account type as Enterprise. The pooled amount appears in a group's spend limits dialog as a monthly budget shared by the whole group.